Neither `GOPRIVATE` nor `GONOSUMDB` reaches Go modules named in `packages`, the field that installs software into a Claude Managed Agents (beta) cloud sandbox before the agent uses it. The agent sets those two Go options during a session with `go env -w`, and by then the `packages` install has run. In an environment with `limited` networking, a module whose host is not on Anthropic's well-known public list should be installed during the session. Both options skip verification against `sum.golang.org`, so apply them to trusted hosts only.